**Modal connection gone after moving from the Claude Science app to Claude. Did I lose my images and data?**

No. You keep your Modal account, your images, and your data. What's missing is the connection itself: Modal connections made in the old Claude Science desktop app, which has closed, don't come over to Claude.

For using Modal with Claude Science in Claude, there is a new plugin for Modal in the Claude Directory, at claude.ai/directory/modal. That plugin is the alternative to the Modal connection you had in the desktop app.